Someone who wants to adjust a video's elements and timeline by hand after agents have edited it can open a studio for manual fine-tuning. The alternative is to stay with Claude, view the edits and go on iterating there. Both routes are described in HeyGen's Claude marketplace listing for HyperFrames by HeyGen, and the studio belongs to HyperFrames.